**`token_vault_connect_mode` (Compliance API)**

`token_vault_connect_mode` is an optional, nullable string on the `integration_user_connected` activity, which GET `/v1/compliance/activities` returns when a user has connected to an integration. It states how a token vault credential sign-in was completed. The value "authorization_server" means the sign-in took place at an authorization server that an administrator provided. The value "mcp_server" means it took place at a tool server that the organization has not registered as a connector. The matching `integration_user_disconnected` activity has no such field.